**What the tunnel proxy validates an upstream certificate against**

Nothing, until it is told: a freshly configured proxy for MCP tunnels on Claude Platform (research preview) trusts no certificate authority (CA) for upstream TLS, and the system bundle is not consulted automatically. This matters for routes whose URL starts with `https://`. A trust anchor can come from a specific bundle, named in `upstream.tls.ca_file`, or from the system CA bundle, enabled by changing `upstream.tls.include_system_cas` from `false` to `true`. One is the minimum, and both may be set.